Zero data retention (ZDR) eligibility extends to the control that trades Claude's response thoroughness against token efficiency, although Covered Models are subject to restrictions. The same control is stable across deployment routes. It is offered on Microsoft Foundry, on Claude Models on Google Cloud in both the Google managed and Anthropic managed forms, on Claude Platform on AWS, on Amazon Bedrock including bedrock-runtime, and on the Claude API itself. This control is the effort parameter.